**New to auto mode in Claude Code. I keep my own dev server running in another terminal. Is Claude supposed to leave programs like that alone?**

Yes, unless you ask otherwise. Claude Code 2.1.341, released on December 9, 2026, changed auto mode so that it tells Claude to stop only the programs that Claude started itself. A dev server that you launched yourself falls outside that group. The exception is your own request: if you ask Claude to stop another program, such as that server, the instruction leaves room for it. To confirm that you're on 2.1.341 or newer, run `claude --version`.